Wei's team runs Claude Code cloud sessions on its own machines through a self-hosted runner. He is chasing a bug live and wants quicker replies, but assumes that only a local terminal can give them.

Fast mode, which makes supported models such as Opus 5.5 up to 2.5x faster at a higher cost per token, works in cloud sessions when it's available on your account. The session can run on Anthropic-managed infrastructure or on a self-hosted runner on the Anthropic API, so Wei's setup qualifies.

Two conditions remain. The session's environment needs Claude Code v2.1.271 or later, so that is the version Wei checks. The normal fast mode requirements also apply in the cloud, such as usage credits on subscription plans and Owner enablement for Team and Enterprise. With those met, he types `/fast on` in the session.